Beatriz built a grid for her consultancy's operations team, with roles down the side and Claude features across the top. The partners' role shows an empty `chat` cell, yet the partners use chat daily. Her script ticks a cell only when it finds a row whose `action` equals the feature name.

The script reads the Claude API's List RBAC Role Permissions endpoint, `GET /v1/organizations/rbac_roles/{rbac_role_id}/permissions` (Claude Enterprise organizations only), and it overlooks blanket rows. Code that enumerates per-feature grants should treat a blanket row as granting every product-feature entitlement it covers, or it will under-report the role's effective access.

Beatriz adds two rules. `capability_access_all` ticks every product feature except `inference_hooks_inspection`, which needs its own row. `capability_access_all_ga` ticks the subset of those for stable features, as it stands at permission-check time. Neither ticks model access.